# Setting up a mixed-platform team on Claude Code 2.1.333

A team lead who is bringing colleagues onto Claude Code 2.1.333 (November 30, 2026) should know four changes from that release.

**Run `/team-onboarding` from the right login.** On Team and Enterprise plans, the command was changed to offer team sharing only in a session on your claude.ai login. Use such a session when you plan to share with the team.

**Read the import output on WSL.** Colleagues on WSL may bring their MCP servers over from Claude Desktop:

```bash
claude mcp add-from-claude-desktop
```

On WSL the command began skipping servers whose values look like Windows paths or use unset variables. It names each server that it skips, and it says which config file it imports from. Ask people to compare the named servers with the ones they expected to get.

**Write shared launch commands with one-value lists.** The flags `--allowedTools` and `--tools` were changed to stop the launch on some lists given as several values. Hand out the single-value form:

```bash
claude --allowedTools "Read,Edit,Write"
```

**Tell Mac users about two skipped folders.** On macOS, searches that begin above `~/Library/Containers` or `~/Library/Group Containers` started skipping those folders. This applies to Claude's `find` and `grep`, and to Grep and Glob in the desktop app's Code tab.